Sofia asked Claude to upgrade the dependencies of a game prototype on her desktop. It ran commands and changed files without a single question. Her teammate Ben tried the same on his machine, and his task sat still.

Both were using Projects in Claude Code (public beta on Pro, Max, Ultra, Team, and Enterprise plans) with a thread, one task's session, running locally through Remote Control. A local thread runs in auto mode, in which Claude runs commands and edits files in that folder without asking each time. That is what Sofia saw.

If auto mode is unavailable or turned off in that computer's Claude Code, as on Ben's machine, the thread runs without it. Any permission prompt it raises then waits for an answer inside the thread. Ben has to open the thread and respond there, since telling Claude to proceed in the project conversation keeps the thread waiting.